Marco, a freelance translator who codes a little, wants every message from one sender to raise an alert, get a star and stop showing as unread. He does those clicks by hand today.

A listener in the Claude Agent SDK email-agent demo (anthropics/claude-agent-sdk-demos) covers this. It is a TypeScript file that exports `config`, which names the event to watch, and an async `handler`, which runs when that event fires:

```typescript
import type { ListenerConfig, Email, ListenerContext } from "../types";

export const config: ListenerConfig = {
  id: "unique_id",
  name: "Listener Name",
  enabled: true,
  event: "email_received"
};

export async function handler(email: Email, context: ListenerContext): Promise<void> {
  if (!email.from.includes("example@email.com")) return;

  await context.notify("Notification message", {
    priority: "high"
  });

  await context.starEmail(email.messageId);
  await context.markAsRead(email.messageId);
}
```

Filtering happens inside the handler. Marco puts his sender's address in the `if` line, and every other email returns before any action runs.